**Attach Open File setting in the Claude Code VS Code extension**

Attach Open File is a setting that Claude Code 2.1.271, released September 14, 2026, added to the VS Code extension. Turning it off stopped the currently open file from being added to messages. The setting did not cover selections: text that the user had selected was still attached even with Attach Open File turned off.